**Should quick tools queue behind a slow one?**

*My agent on the Claude Messages API has a slow `run_tests` tool, made async, and some tools that return in seconds. How should the loop answer each kind while tests are going?*

Answer both kinds immediately, with different results. When Claude calls `run_tests`, start the tests and reply at once with a running result, a `tool_result` whose `status` is `"running"`. When Claude calls a quick tool, reply at once with its final result, even if the tests haven't finished.

Whenever the loop is answering calls, check for late results as well. A late result is a further `tool_result` for a call you earlier marked running. Any that are ready belong in the same message as your answers, as in Anthropic's example Python loop.